Leasing agents at a property management company keep a shared document of text to paste into Claude. It mixes house rules for writing listings, a weekly vacancy prompt that someone runs on demand, and a long brief for comparing nearby rents. The developer replacing that document has to decide what each piece should become.

A Claude Enterprise plugin, a package that extends Claude for an organization's members, has a component for each:

- The listing rules become a **skill**: instructions and files that Claude loads when a task calls for it.
- The vacancy prompt becomes a **command**: a saved prompt that a member runs by typing `/` followed by the command's name.
- The rent comparison becomes an **agent**: a helper assistant with its own instructions, to which Claude can hand part of a task.

All three can ship in one plugin. The Plugins API that uploads it is available to Claude Enterprise organizations only.